To decide whether an SSH connection is permitted, Claude Desktop takes the `hostname` that `ssh -G` prints for the host and compares it with patterns approved by the organization. No match means the connection is refused, and the jump hosts that Desktop checks face the same test. For users with a Claude account, the patterns come from the managed settings key `sshHostAllowlist`. Permitting `bastion.example.com` along with `devboxes.example.com` and its subdomains looks like this:

```json
{"sshHostAllowlist": ["*.devboxes.example.com", "bastion.example.com"]}
```